Government agencies can put AI solutions in place without provisioning or managing infrastructure of their own when the models come fully managed and serverless, delivered as APIs. That is how Anthropic, writing on April 2, 2025, described Claude as offered on Vertex AI, Google Cloud's platform, for agencies with technical and security needs to meet.